Before asking his team to rely on a new security check, Noah, a QA engineer at a booking service, wants to watch it catch something and fail.

The CI documentation of the Claude Security plugin for Claude Code gives a way to try its GitHub Action. Noah opens a pull request that adds the workflow file, `.github/workflows/claude-security.yml`. It must not be a draft, since drafts pass with no scan in the sample workflow.

To see a finding fail the check, he adds an obvious flaw, such as a shell command built from a request parameter. The flaw goes into code that the product actually runs, because a flaw in unused code can go unreported.

Two precautions apply to the planted bug. Noah keeps it out of preview deployments, and he removes it before he merges the pull request.